During a code review, an application security engineer notices that a research bot's page turns certain blocks of chat text into clickable links. She asks whether a hostile website could trick the agent into printing such a block.

In Anthropic's Chat SDK × Claude Managed Agents quickstart (`anthropics/claude-quickstarts`, `managed-agents/chat-sdk`), the research card reaches the browser as a fenced ```` ```card ```` block of JSON. Text written by the agent flows through the same renderer, so a prompt-injected page, meaning a web page carrying instructions aimed at the agent, could lead to an imitation of the fence. The page therefore validates the fence strictly before the JSON becomes a link: the stats must be numeric and the session ID must have the right shape. According to the quickstart's `skill.md`, the worst case after validation is a cosmetic box linking to the Anthropic Console. It recommends keeping this check when copying the pattern.